**The `md5` field in `DocumentMetadataResponse`**

In the Claude Compliance API, `md5` is a string field on `DocumentMetadataResponse`, the object returned by the project document `/metadata` endpoint. Its value is the MD5 hash of the document content, computed over the UTF-8 encoding and written in lowercase hex.

```
md5: string
```

The hash matches the `content` field returned by the sibling content endpoint, `GET /v1/compliance/apps/projects/documents/{document_id}`.